**What is Claude Duet?**

Claude Duet is an app for busy professionals in which Claude comes to you first, acting as a proactive agent for work. Anthropic presents it in "Meet Claude Duet: Your Proactive Agent for Work." In a related product update, Anthropic said Claude Duet was out of research preview and available in more than 150 countries for Pro, Max, Ultra, and Team plans, with no waitlist. The same update said Anthropic was working to bring it to the EEA, the UK, and Switzerland next.